**Create Bundle Credential (Claude Tag API, beta)**

Create Bundle Credential adds a credential to a Claude Tag Bundle, an object attached to Slack channels or workspaces.

```
POST /v1/organizations/claude_tag/bundles/{bundle_id}/credentials
```

Once it is added, sessions that use the Bundle can reach the credential's hosts and paths with any HTTP method, and Claude Tag adds the credential to those requests. One limit holds in an Anthropic-hosted environment: there, this does not apply to Claude's fetch tool or to API requests and Git operations on GitHub.